**Q: Crunched works on big, complicated Excel financial models, so I assume wiring Claude into it took the team months. True?**

No. Anthropic's case study on Crunched says the company implemented its Claude integration in less than a day. Crunched is an AI Excel analyst for power users in investment banking, private equity and consulting. The under-a-day figure refers to the Claude integration itself. The product also includes parts that Crunched built on its own, such as a context searching and management system that it developed before Claude Sonnet 4.5, and a dedicated system for detecting finance-specific errors.